The Parallel Search plugin for Claude lets users search the web, read specific pages and compare sources side by side. Its Claude marketplace listing suggests three uses in particular: company research, image search, or a web research report with citations. The listing phrases this as "Use Parallel for company research, image search, or a web research report with citations."